How many gardeners asking about pesticides ended up with no answer last week? The owner of a plant-care chatbot can't say, even though the bot resends declined questions to a second Claude model.

Resending is called fallback, and the declined response is a classifier refusal, marked by `stop_reason` set to `refusal` in the Messages API. Monitoring it takes two logs. The first records each refusal. The second records each response that a fallback model served. The alert goes on the gap between the two counts.

If the bot logs 40 refusals and 31 fallback responses in a day, the difference of nine is what deserves investigation. Error dashboards can't supply these numbers, because a refusal arrives with HTTP status 200 and error rates leave it out.